**Code review: microphone handling in a voice-note MCP App for Claude**

The submitted JavaScript decides whether to show a record button like this:

```js
const perms = app.getHostCapabilities()?.sandbox?.permissions;
if (perms) {
  enableRecordButton();
}
```

**Comment 1: this gate fails on phones.** Claude on mobile leaves camera and microphone out of `app.getHostCapabilities()?.sandbox?.permissions`, so the field says nothing useful there. Drop the check, call `getUserMedia()` when the user taps record, and catch a refusal:

```js
try {
  stream = await navigator.mediaDevices.getUserMedia({ audio: true });
} catch (err) {
  offerTypedNote();
}
```

**Comment 2: the refusal path is the normal path on Android.** MCP Apps in Claude on Android have no access to the microphone, camera, or location. The typed-note fallback must be a finished feature.

**Comment 3: confirm the permission request.** On iOS the microphone becomes usable only when the app has requested it in `_meta.ui.permissions` and the user has allowed it. Also make sure the record button doesn't live in a view that Claude allows to embed a site, because such a view can't use the microphone or the camera.

**Comment 4: test in both WebViews.** Mobile rendering happens in a native WebView: `WKWebView` for iOS, `WebView` for Android. The web design principles carry over, but the layout still needs adapting for a constrained viewport and touch interaction, so try the button with a finger on each platform before merging.